**How to fetch a session's events and files after a run (Claude Managed Agents, Ruby SDK)**

This procedure reads what happened in a Managed Agents session, saves one of its files to disk, and then removes the session. It assumes a `client` built with `Anthropic::Client.new` and an existing `session`.

**1. Read the events.** A live stream is not required. Listing the events is the polling alternative, and `auto_paging_each` walks through every page of results so the block sees each event in turn.

```ruby
client.beta.sessions.events.list(session.id).auto_paging_each do |event|
  puts "#{event.type}: #{event.id}"
end
```

**2. List the session's files.** Use the files API with the session ID as `scope_id`, and include the `managed-agents-2026-04-01` beta in `betas`.

```ruby
files = client.beta.files.list(
  scope_id: session.id,
  betas: ["managed-agents-2026-04-01"]
)
```

**3. Download one.** The listed files are in `files.data`. Pass a file's `id` to `client.beta.files.download`, read the response, and write the bytes with `File.binwrite`.

```ruby
content = client.beta.files.download(files.data[0].id)
File.binwrite("output.txt", content.read)
```

**4. Delete the session** once it is no longer wanted. The only argument is the session ID.

```ruby
client.beta.sessions.delete(session.id)
```

Notice that the steps use different namespaces. Events live under `client.beta.sessions.events`, deletion is on `client.beta.sessions`, and both file calls sit under `client.beta.files`, where `scope_id` is what ties the listing to one session.